A bike-share operator's voice assistant should speak only once the answer about last quarter's top riders is ready. Today it reads every API response aloud, including half-finished ones. Behind it, Claude Opus 5.6 writes a script that queries trip data from a code execution container. That feature is programmatic tool calling on the Claude API, and it requires code execution tool version `code_execution_20260120` or later.

The workflow ends after the code execution completes. The final response has `stop_reason: "end_turn"`, and its `content` holds a `code_execution_tool_result` block reporting the run, followed by a `text` block with Claude's answer to the user. The assistant should send that `text` block to speech. A response with `stop_reason: "tool_use"` and a `tool_use` block whose `caller` names a code execution version is only a pause, and it needs tool results before anything final arrives.